# Decision guide: which sign-in prompt is Claude Desktop showing?

Several sign-in prompts can appear around Claude Code sessions in the Claude Desktop app, and they don't share one fix. Start from the wording and the kind of session.

**Does the message start with `Authentication required`?** Then it is a different case, the Not logged in error, and the guidance for that error applies instead of the steps below.

**Is it a `Sign in again to continue` card in a Remote Control session?** Look at Trusted Devices, which can ask for a more recent sign-in.

**Is it the same card in a local, WSL, or SSH session in the Code tab?** The session needs a new saved sign-in and you haven't signed in recently. Click **Sign in again** on the card and sign in. With or without single sign-on (SSO), this request is routine up to about once a month, counted for each account and organization on each computer.

**Is there a banner at the top of the Code tab starting with `Sign in again to use Claude Code`?** The banner has its own **Sign in again** control. Click it there.

**Do you work behind a company proxy or gateway on an older release?** Before Claude Desktop v5.11492.0, the Code tab could lose its saved sign-in when a proxy or gateway answered its background renewal with a JSON error. If your version is older than that and the card for local, WSL, or SSH sessions returns within three weeks for the same account, organization and computer, update the app.